**"Token expired" in Zoom Team Chat development**

"Token expired" is the error a Zoom Team Chat app sees once its access token has run out. According to the Team Chat troubleshooting guide in the Zoom plugin for Claude, from Anthropic's knowledge-work-plugins repository, user tokens last 1 hour. The recommended solution is to implement token refresh: detect the error, use the refresh token to obtain a new access token, and retry the request with it.

```javascript
// Implement token refresh
if (error.message.includes('token expired')) {
  const newToken = await refreshAccessToken(refreshToken);
  // Retry request with new token
}
```